**Doesn't a security agent need a shell to compile and run the target? Why does the Claude Cookbook threat-modeling agent have write access but no Bash?**

The threat-modeling agent works by reading code, and its engagement context (the scope statement appended to its system prompt) describes the target as "read-only source (no execution)". In the vulnerability detection recipe of April 22, 2026, written for the Python Claude Agent SDK and `claude-opus-4-7`, three options set its tools and permissions:

```python
tm_options = ClaudeAgentOptions(
    allowed_tools=["Read", "Write", "Edit"],
    disallowed_tools=["Bash"],
    permission_mode="acceptEdits",
)
```

`Read` lets the agent open the C code. `Write` and `Edit`, together with `permission_mode="acceptEdits"`, let it save its result as `THREAT_MODEL.md`. The shell tool is blocked by name through `disallowed_tools=["Bash"]`.